A question such as "What did we decide about the API migration timeline?" can have its answer spread across chat, a wiki and a project tracker. Anthropic's enterprise-search plugin handles this by turning the one question into source-specific searches that run in parallel, ranking and deduplicating the hits, and merging them into one coherent answer. The skill that does this work is search-strategy, which describes itself as the core intelligence behind enterprise search. Its frontmatter (the metadata at the head of `SKILL.md`) carries the setting `user-invocable: false`.